Section 8.3, Adverse Events and Serious Adverse Events, carries an instruction marked critical in Anthropic's clinical-trial-protocol skill: "CRITICAL: Generate ALL subsections 8.3.1-8.3.9 with complete regulatory definitions." When Claude drafts this part of a clinical study protocol, it is expected to produce every one of those subsections, from 8.3.1 through 8.3.9, and to write the regulatory definitions out in full.